**Q: I always end up reshaping the headcount reconciliation before I can send it to department heads. What should I tell Claude so I can skip that step?**

Ask for the output by cost center. Budget owners are accountable along those lines, so a reconciliation rolled up that way is ready to forward. In Claude Academy's sample prompt for Claude Cowork, the closing clause does this: "write the reconciliation by cost center to the close folder." The principle is to organize output for the reader. Claude compares the HR roster, the headcount plan and payroll in the general ledger, then groups the differences under the cost centers that those owners answer for.